Resending an agent's entire multiagent configuration isn't required for a small edit in Claude Managed Agents (beta). Send only the part that should differ, put a `type` on each object that is included, and leave the other keys out so that their stored values survive. Lists in `predefined_agents` and members whose `type` changes are exceptions, since they get replaced. This level-by-level merge applies when the agent's block is already `multiagent_20261001` and the `agents.update()` call sends that same type.